**Q: How does the claude-automation-recommender skill tell that a project uses Supabase, and what does Supabase MCP give Claude?**

The detection signal is `@supabase/supabase-js` in the project's dependencies. The skill, which belongs to the Claude Code Setup plugin in anthropics/claude-plugins-official, lists Supabase MCP as best for projects that use Supabase for their backend or database. Its other listed triggers are a need for auth plus a database, as in user management apps, and real-time features such as live data sync.

Supabase MCP is a Model Context Protocol server, meaning it connects Claude to an external service. With it, the skill says, Claude can query tables, manage auth and interact with Supabase storage directly.